A developer reviewing add-ons for his investment club wants the exact names of every call that touches a member's exchange account, so that he can record them in the club's notes.

The OKX-Global-ATK-Simple plugin in the Claude marketplace lists eleven account tools for the OKX crypto exchange, all beginning with account_get:

```
account_get_asset_balance
account_get_balance
account_get_bills
account_get_bills_archive
account_get_config
account_get_max_avail_size
account_get_max_size
account_get_max_withdrawal
account_get_positions
account_get_positions_history
account_get_trade_fee
```

Two names concern balances, two concern bills, two concern positions and three contain max, while account_get_config and account_get_trade_fee stand alone. The listing describes the OKX connector as read-only, and it says that portfolio monitoring of balances, positions, earn holdings, transaction history and fees happens via OAuth.